# Design Note: Populating a Model Menu for a Skills-Based Feature

An internal tool lets staff choose which Claude model handles a document request. The feature calls Agent Skills (organized folders of instructions, scripts, and resources) through the Messages API, so the menu should offer only models that support Skills.

**Selection rule.** Skills cannot run without the code execution tool. For that reason, a candidate model should appear in the code execution tool's API support section before it is added to the menu.

**Menu contents.** These model IDs are supported for Agent Skills through the API, grouped by family:

- **Fable:** `claude-fable-5-2`, `claude-fable-5-1`, `claude-fable-5`
- **Mythos:** `claude-mythos-5-2`, `claude-mythos-5-1`, `claude-mythos-5`, `claude-mythos-preview`
- **Opus:** `claude-opus-5-6`, `claude-opus-5-5`, `claude-opus-5`, `claude-opus-4-8`, `claude-opus-4-7`, `claude-opus-4-6`, `claude-opus-4-5-20251101`
- **Sonnet:** `claude-sonnet-5-6`, `claude-sonnet-5-5`, `claude-sonnet-5`, `claude-sonnet-4-6`
- **Haiku:** `claude-haiku-5-5`, `claude-haiku-4-5-20251001`

Two of the IDs end in a date, `claude-opus-4-5-20251101` and `claude-haiku-4-5-20251001`, and the menu should store them in that full form.

**Help text.** The panel beside the menu explains how the feature behaves, and one line covers retention. Agent Skills are not eligible for zero data retention (ZDR), and Skill data is kept according to the standard policy. That status is stated for the Skills feature as a whole, so the line appears once and is not repeated per model.

**Maintenance.** Whoever adds a menu entry later repeats the selection rule above: verify the model against the code execution tool's supported models, then add its exact ID under the matching family.